`meeting:write:open_app` is the Zoom granular OAuth scope for adding a meeting app, and `meeting:delete:open_app` is its counterpart for deleting a meeting app. The pair makes up the In-Meeting Apps table of the scopes reference in the partner-built Zoom plugin for Claude. Each name is also listed with an `:admin` suffix, while a `:master` variant is listed for neither.